# Decision Guide: Which Thinking Setting Does a Claude API Fallback Attempt Use?

A fallback attempt is a server-side retry on a substitute model, configured through an entry in the `fallbacks` array of a beta `/v1/messages` request in the Claude API. Each entry has an optional `thinking` field, which accepts `BetaThinkingConfigEnabled`, `BetaThinkingConfigDisabled`, `BetaThinkingConfigBetweenTools`, `BetaThinkingConfigAdaptive` or null. The rules for an omitted or `null` value apply with the `server-side-fallback-2026-07-01` beta header. Below, "the model's unset type" means the thinking `type` that the entry's `model` uses when a request leaves out `thinking`.

**Does the entry supply a thinking configuration?** If so, that configuration governs the attempt.

**Is the entry's `thinking` set to `null`?** The attempt uses the model's unset type.

**Is the field omitted?** The outcome depends on the request:

- When the request doesn't set `thinking` either, the model's unset type applies.
- When the request sets `thinking` and the entry's `model` supports that `type`, the attempt uses the request's `thinking`.
- When the request's `type` is `between_tools` and the entry's `model` lacks support for it, the attempt uses `disabled`, provided the model supports `disabled`.
- In any other case where the entry's `model` doesn't support the request's `type`, the model's unset type applies.

Where the attempt falls to the model's unset type, the request's `thinking.display` still applies if the model allows it.

An omitted field and a `null` field therefore lead to different results. Leaving `thinking` out carries the request's setting over where the substitute model supports it, while `null` selects the model's unset type regardless of the request's `type`.